Amazon Bedrock stands apart from the other platforms that offer Claude Sonnet 5.6, because its model ID is `global.anthropic.claude-sonnet-5-6`, used with the `bedrock-runtime` endpoint. Five other platforms share the shorter `claude-sonnet-5-6`: the Claude API, Claude Platform on AWS, Microsoft Foundry, Claude Models on Google Cloud (Anthropic managed), and Claude Models on Google Cloud (Google managed).